**Q: I ran my eval once on four Claude model and effort combinations. One scored 4 points higher than the others. Is that my winner?**

Not on that evidence. In an eval-driven search for a cheaper Claude configuration, each model × effort combination (a "cell") that you run once gives you pass/fail evidence against your quality floor. It does not give you a ranking. A single pass can swing several points on sampling alone. One recorded example on a small eval set swung about 8 points, with ±6 across repeats. A 4-point lead sits inside a spread like that, although your own eval's spread needs its own measurement. Use the single run to decide whether the cell cleared the floor, and don't order the cells by small score gaps.